Keeping formatting intact, letting a reviewer stay in the tool they already use, and getting native support for cell comments are the reasons Anthropic gives for building a review workbook inside Excel itself. That route runs through the Office agent and applies only if Claude in Excel / the Office agent is available. It is the preferred path in the Excel Output Spec, a reference file of the tabular-review skill in the corporate-legal plugin of the claude-for-legal repository.